`thinking: {"type": "disabled"}` switches thinking off on Claude Haiku 5.5 (`claude-haiku-5-5`), Claude Opus 5 (`claude-opus-5`) and Claude Sonnet 5 (`claude-sonnet-5`). Without any `thinking` parameter, all three use adaptive thinking, in which Claude determines when and how much to think. Claude Haiku 5.5 and Claude Opus 5 add a condition: send `disabled` at `high` effort or below. A Claude Messages API request body for Claude Haiku 5.5 looks like this:

```json
{
  "model": "claude-haiku-5-5",
  "max_tokens": 1024,
  "thinking": {"type": "disabled"},
  "output_config": {"effort": "low"},
  "messages": [{"role": "user", "content": "Tag this ticket: printer offline."}]
}
```